**Worked example: one answer through Pratham's Anytime Testing Machine**

The Anytime Testing Machine (ATM) is the practice assessment system of the Indian education nonprofit Pratham. It uses Claude from end to end: to write curriculum-aligned questions, digitize handwriting, score answers against structured rubrics and return personalized feedback. Suppose a student gets a science question wrong on a practice exam. Following the Claude customer case study on Pratham, which does not name the Claude model version used, the answer travels through these stages.

**Paper and photo.** The student writes the answer by hand on paper and takes a photograph of it.

**Text and evaluation.** The system turns the image into text. Claude then assesses the response on three dimensions: content, accuracy and expression.

**Drafting feedback.** A bare mark would leave the student with a wrong answer and no context. Claude's feedback instead explains concretely which concept the student missed and points clearly to what to study next. The feedback can mix languages. Sravana Chandra, Pratham's AI Lead, said: "Given Claude's linguistic capabilities, it was readily able to handle feedback generation in a mix of Hindi and English, using English terms where relevant (such as for scientific terms) while keeping most of the text in Hindi."

**Teacher review.** Before the student sees anything, a teacher reviews the AI-generated feedback and can refine it. This step is a core design principle of the ATM, grounded in Pratham's belief that a teacher matters more, not less, once AI enters the classroom. Chandra noted that teachers feel empowered because they stay the final evaluators, and teachers report that automated grading leaves them free for targeted instruction rather than administrative work.